In code review for a warehouse inventory assistant, a pull request adds one argument so that the Claude API will explain prompt cache misses. The reviewer leaves a curious comment: comparing two requests must mean remembering the first one, so what exactly is kept?

The argument is the `diagnostics` object, which opts a request in to cache diagnostics. The feature has qualified eligibility for zero data retention (ZDR), and restrictions apply to Covered Models. Prompts and Claude's outputs are not stored. One thing is retained briefly: a fingerprint of cryptographic hashes and token-count estimates, which allows comparison against the next request.

The author can answer precisely. Each request that includes `diagnostics` leaves a short-lived fingerprint keyed by the response `id`, with no prompt text or output in it, and requests that omit the object leave no fingerprint.